Whether an application reaches Claude through Claude Platform on AWS, Amazon Bedrock, Amazon Bedrock (bedrock-runtime), Microsoft Foundry or the Claude API itself, it can rely on a stable feature for storing information across conversations. The same stable status holds for Claude Models on Google Cloud, in the Anthropic managed version and in the Google managed one. The feature is an Anthropic-provided tool that Claude 4 and later models can use, called the memory tool.